Nadia, a front-end developer, has built a dropdown that lets managers break down a Claude artifact report. Now she is asked for a similar control on the connector report, and she wonders whether the options must change.

They can stay as they are. In the Claude API's beta organization Analytics API, `BetaAnalyticsConnectorGroupBy` is a dimension to group connector activity by, and it has three values:

```
BetaAnalyticsConnectorGroupBy = "product" or "rbac_group_id" or "user_id"
```

These are the same three dimensions that `BetaAnalyticsArtifactGroupBy` offers for artifact activity: `"product"`, `"rbac_group_id"` and `"user_id"`. The two types have different names, one for connectors and one for artifacts, but their value lists match. Nadia reuses her three options, so a manager can view connector activity by product, by group ID or by user ID.